**The Auth IG Call**

The Auth IG Call is the recurring meeting of the Model Context Protocol (MCP) Authorization Interest Group. It lasts 45 minutes and has a fixed slot every 2 weeks, but each meeting is built from its agenda. Typical items are problem pitches, progress updates on SEPs (proposals in MCP's SEP process) or ext-auth extension drafts, demos of prototypes or reference implementations, and deployment or interoperability reports. When the agenda is thin, the call is cancelled in the agenda thread and the slot carries over to next time.